Before letting an assistant near her inbox, a sales manager named Dede wants to be sure that no message reaches a client until she has read it. She plans to ask Claude for replies and tidy-ups of her proposal files, and she assumes it will always pause for a yes.

That assumption doesn't hold in every setting. With the Microsoft 365 connector, which links Claude to Outlook, OneDrive, SharePoint, and Teams, some settings, such as **Auto**, let Claude send mail and change files without asking first. A request about a reply or a file could therefore be carried out with no confirmation step. Because Dede wants to approve each change herself, she should set up approval of changes in Microsoft 365 before she starts using the connector, and not after her first request has already gone through.